To judge whether designed miniprotein binders resemble small proteins that reached patients, a reviewer needs a yardstick of computed properties. Such a yardstick cannot set pass marks: sixteen marketed or clinical proteins are survivors that validate no threshold, and a design falling beyond a range may be on the better side, with fewer chemical liabilities or a less hydrophobic surface. Falling outside therefore calls for a closer look and settles nothing. This is how Anthropic's binder-gauntlet back-tests page (`backtests.md`, anthropics/life-sciences on GitHub) frames its descriptor ranges, which cover those 16 proteins within a set of 24 public references.